**Test plan: a streaming agent built on the Claude TypeScript tool runner**

The system under test uses the beta `client.beta.messages.toolRunner` with `stream: true` and tools defined through `betaZodTool`. It reads `stop_reason` from `finalMessage()` on every turn. Each case gives a simulated condition and the expected behaviour.

**Group 1: tool input**

1. *Input parses, but a required field is absent.* Zod validation catches it, and `run` is never called.
2. *Input is JSON that cannot be parsed.* The `for await` loop rejects. The agent catches the error and re-issues the turn with `client.beta.messages.toolRunner({ ...runner.params })`.
3. *Same condition, outgoing request inspected.* It contains no `is_error` tool result. The `tool_use` block was incomplete, so no `tool_use_id` exists to reply to.
4. *Unparseable input repeats.* The agent gives up when its cap on consecutive failures is reached.
5. *The loop throws an `Anthropic.APIError`.* The agent rethrows it without re-issuing the turn.

**Group 2: `stop_reason`**

| Case | Tool call in turn | `stop_reason` | Expected |
| --- | --- | --- | --- |
| 6 | yes | `tool_use` | continue |
| 7 | yes | `pause_turn` | continue |
| 8 | yes | `max_tokens` | stop |
| 9 | yes | `end_turn` | stop |
| 10 | either | `refusal` | stop |
| 11 | either | `schema_enforcement_failed` | stop |

Cases 8 and 9 are samples of a wider rule: a turn holding a tool call stops on any value other than `tool_use` or `pause_turn`.

For case 7, record the installed version of `@anthropic-ai/sdk`. The runner resumes `pause_turn` by itself from 0.121.0 onward, so assert automatic resumption only on that release or a later one.